It is the first morning of a retailer's holiday sale, and the on-call engineer, Aisha, watches the shopping assistant's Claude API calls fail after traffic spiked. The errors show that usage grew too quickly, and she needs to decide what to do next.

She has hit a ramp limit, the Claude API's cap on how fast an organization's token usage on a model can grow, which returns a 429 rate_limit_error. In the changelog entry "Claude API adds ramp limits," Anthropic advises three steps in order. First, wait the number of seconds given in `retry-after`. Second, keep traffic steady at the level where requests succeed. Third, raise traffic gradually.

The steps follow from what the limit measures, which is the speed of growth. Aisha pauses for the `retry-after` period, holds the assistant at a volume that goes through, and increases it slowly from there.